**Worked example: following the Claude Code WebFetch domain safety check**

The WebFetch tool in Claude Code retrieves web pages for Claude. Before a fetch, it checks the site's hostname against a safety blocklist maintained by Anthropic. The sequence below is the same on the Claude API, Amazon Bedrock, Google Cloud's Agent Platform, Microsoft Foundry and Claude Platform on AWS.

**10:00.** Claude requests `https://docs.example.com/guide/setup`. Claude Code sends `docs.example.com` to `api.anthropic.com`. The path `/guide/setup`, the full URL and the page contents are left out of this check. The hostname passes, and the passing result is cached for five minutes.

**10:03.** Claude requests `https://docs.example.com/guide/usage`. The hostname is the same and is still inside the five-minute cache period.

**10:04.** Claude requests a page on a different hostname, and the check comes back blocked. Blocked and failed hostnames are handled differently from passing ones: Claude Code checks that hostname again on the next request for it.

**Later, on another network.** This network blocks `api.anthropic.com`, so the check cannot complete and WebFetch requests fail. They keep failing until the domain is allowlisted or the check is turned off in Claude Code settings:

```json
{
  "skipWebFetchPreflight": true
}
```

After that change, WebFetch tries to retrieve whatever URL is requested and never consults the blocklist, including for the hostname that was blocked at 10:04. To restrict which domains Claude can reach in this configuration, combine the setting with `WebFetch` permission rules.